**The Deprecated Features registry in the Model Context Protocol specification**

The Deprecated Features registry is a page of the Model Context Protocol (MCP) specification. It lists every specification feature that is currently in the Deprecated state under the feature lifecycle and deprecation policy, SEP-2596. The registry is a derived view rather than the authority: it is kept consistent with the per-feature deprecation notices and the changelog entries, and those notices and entries are the normative records of each deprecation.